History inherited from a different account may arrive at the model with some reasoning missing. Say your code sends Claude Sonnet 5.6 a conversation whose thinking blocks (earlier reasoning returned to the Claude API) were generated under that other account, which has since lost its good standing. The API may discard those blocks, and Claude Sonnet 5.6 replies without them rather than returning an error. The cause is the good-standing rule, which also covers Claude Sonnet 5.5, Claude Haiku 5.5, Claude Opus 5, 5.5, and 5.6, and the Claude Fable and Claude Mythos models.